# Questions and answers: group visibility on Claude Enterprise plans

**Why can't members see a group that exists?**
Groups appear only on admin surfaces by default. An admin opens them up in the Visibility settings section while creating or editing the group.

**Does making a group discoverable reveal who is in it?**
No. "Discover this group" allows lookup by name and exposes no members, spend limits, or role assignments. Names and email addresses come from a separate setting, "See group members." The third setting, "Share resources with this group," allows sharing of projects, skills, and plugins.

**Who receives each setting?**
Either Group members or Everyone in the organization. A setting with both options unchecked is off.

**Can a group be hidden from admins?**
It can't. Owners, Primary Owners, and custom roles with Identity & Access access always see every group.

**A change was saved but isn't showing. What now?**
New visibility settings can take a few minutes to appear in-app. The Visibility column in the groups list shows the current state.

**Do the settings carry over to other child organizations?**
They don't. The parent organization manages groups, membership, and SCIM sync for its child organizations, but visibility is configured in each organization separately.

**Does switching off sharing withdraw projects already shared?**
It blocks only new shares. To revoke existing ones, select "Remove this group's access to all [number] projects" under Visibility settings in the edit form and save. That option doesn't stop future sharing, so use both for both effects. The removal is a background job that can take several minutes or longer above 1000 shared projects.